**Developer API keys, access tokens and Managed Agents scripts**

A Developer API key or a Claude API access token lets a script confirm its own tool call in a Claude Managed Agents session with async tools. A script here is one that the agent starts and that makes tool calls. Neither credential should be given to the agent. The AWS or Google Cloud credentials of a self-hosted worker open the same path. With such a worker, run tool calls in a place from which they can reach neither those credentials nor the cloud metadata server.